The assistant-ui quickstart, found at `managed-agents/assistant-ui` in Anthropic's claude-quickstarts repository, is a spreadsheet analyst in a chat window. Its frontend is entirely assistant-ui, which supplies the composer, the thread, the sidebar and the tool cards. Its backend is entirely Claude Managed Agents, Anthropic's hosted agents with server-side sessions. Each conversation gets one session, and that session holds the transcript, runs `bash` with pandas in a sandbox, and streams every step back as events.